**Q: My understanding is that the probability from Clinical Trial Forecast comes out of a Monte Carlo simulation, and that the write-up gets fact-checked afterward. Have I got that right?**

Yes, on both counts. In Anthropic's Clinical Trial Forecast skill, phase 4 (Model) builds a Monte Carlo simulation, and a critic reviews it. Phase 5 (Report) then writes the report, after which each headline claim is checked and corrected. These are the last two of the skill's five phases, following Registry, Trial cards and Research. Separate sub-agents carry out each step, so the agent doing a check is never reviewing its own work.